Librarians using a cataloguing agent can switch it to "browse only" mid-session, and the code responds by sending a shorter `tools` array without the write tools. The agent runs on Claude Fable 5.1 via the Claude API, where preserved thinking applies. Every `thinking` block's `signature` records the set of `tools` in force, so swapping the list in place is an edit. Reasoning after that point is lost (`drop_block`) or the request fails (`error`).

The fitting mechanism is `tool_removal` and `tool_addition`. Entering a mode such as read-only or plan withdraws the unwanted tools with `tool_removal`, and leaving it re-offers them with `tool_addition`, while the declared `tools` list is not swapped. The mode's instructions follow the same principle: they arrive as an appended message and not as a replaced system prompt.